**How do I control which model the `sonnet` and `opus` aliases point to?**

*Experienced Claude Code user on Bedrock here. I want to decide what the short model names resolve to. Is there a knob?*

Two of them. Claude Code 1.0.88 (August 22, 2025) introduced `ANTHROPIC_DEFAULT_SONNET_MODEL` and `ANTHROPIC_DEFAULT_OPUS_MODEL` for controlling the model aliases, meaning the short names that stand in for a specific model. Three aliases were covered: `opusplan`, `opus` and `sonnet`. Since you're on Bedrock, note that the same release updated the Bedrock default Sonnet model to Sonnet 4. That default changed again afterward: version 2.0.8 (October 4, 2025) updated it to `global.anthropic.claude-sonnet-4-5-20250929-v1:0`.